**Briefing: Shapes MCP for a Team That Runs Performance Reviews**

*Subject.* Shapes MCP connects Claude to the live HR data that an organization has in Shapes. This briefing covers three points from its Claude Marketplace listing that matter to a team working on performance reviews: the relevant tools, who sees what, and the effort of connecting.

*Tools.* Five of the listed tools have `performance_review` in their names. Three begin with `get_` and are named for cycles, participants and reviewers:

- `get_performance_review_cycles`
- `get_performance_review_participants`
- `get_performance_review_reviewers`

Two more end in `_insights`, one named for cycles and one for participation:

- `performance_review_cycle_insights`
- `performance_review_participation_insights`

*Visibility.* The listing states, "Your existing Shapes permissions carry through to every conversation." It draws the consequence that each person sees only the data they are already allowed to see. The claim covers every conversation with Claude and every person using the connection, so conversations about performance reviews fall under it as well. The deciding factor is the set of permissions a person already holds in Shapes.

*Setup.* By the listing's account, connecting Shapes MCP to Claude takes minutes and calls for no engineering work. The time is given as "minutes," and the listing's entry point is a link labelled "Add to Claude."

*Attribution.* The statements on permissions and on setup are the listing's own claims about the Shapes plugin.